`clear_tool_results_above_tokens` and `compact_history_above_tokens` are the two long-session settings in anthropics/commerce-agents, the repository of a Claude shopping agent and merchant agent. The first applies to the Claude 5.5 models, such as `claude-opus-5-5`, and the second applies to earlier models. The two groups of models run different turn loops, yet the repository's deployment guide states that a stored conversation continues on either side.